A solutions architect at a fitness app company has drawn a five-layer diagram for a coaching assistant and wants to know, before anyone writes code, whether it is overbuilt.

Anthropic says in its October 22, 2026 article "Building agents: When to fold subagents into your main agent loop" that it often sees proposed designs follow a familiar progression: an intent classifier, a fixed multi-step reasoning pipeline, user-segment buckets, separate recommendation branches, and a multi-agent orchestrator on top. The feedback in these cases is often that most of the structure was doing work the model no longer needed done for it. The suggested alternative is one clear system prompt, 4-5 thin data tools, and firm output guardrails, which would cover most of the use case. The article also says that, starting with Opus 4.5, models became capable of managing far more in a single loop than most teams expected.